Claude Console setup for Claude Code ends with steps that each invited user completes personally. The user accepts the Console invite, checks the system requirements, installs Claude Code, and then logs in with Console account credentials. These four tasks follow the admin's work of adding users to the Console organization and assigning their roles.